**Can my MCP server just do a plain string comparison between each header and the body value?**

No, two cases need more care under the Model Context Protocol (MCP) Streamable HTTP transport, revision 2026-07-28.

First, `Mcp-Name` and `Mcp-Param-{Name}` headers may arrive in the Base64 sentinel encoding, which wraps the value in `=?base64?` and `?=`. Servers MUST decode such a value before comparing it with the body. This header, for instance, matches the body value `"Hello, 世界"` once decoded:

```text
Mcp-Param-Greeting: =?base64?SGVsbG8sIOS4lueVjA==?=
```

Second, for integer parameter values, servers SHOULD compare the header and the body numerically rather than as strings. Under that rule `42.0` and `42` are considered equal, although their text differs.